Departments at a logistics company keep adding skills, and the platform engineer wants a signal when the catalogue becomes too big for Claude in Office, rather than hearing about it from confused users.

In Claude for M365 deployed through third-party platforms, a bootstrap endpoint returns admin-provisioned skills, and the add-in keeps 200 names. A response with more than 200 different names produces two signals. Users see a note at the top of the list under Skills that states how many skills the organization has and that Claude can use only 200. The add-in also sends this warning log record to the OpenTelemetry collector at `{your_url}/v1/logs`:

```text
Bootstrap skill count exceeds cap — truncating
```

On the record, `count` is the number of different skill names in the response and `cap` is 200. The collector might not receive it for the bootstrap call made when the add-in sets up a new connection.